**Provisioning rules** in Claude for Government place people according to their group membership. A tenant administrator adds them on the **Identity and access** page. They have a precondition: the agency's identity provider must first have pushed at least one group over SCIM, the connection through which the provider creates accounts automatically. Once the first group has arrived, the rules can be added.